A developer building a code review bot has an agent that asks her server to run the project's test suite. Her function finishes and has a line of output, and she needs to hand that output back so the agent can carry on.

In Claude Managed Agents, a function that your own code runs on the agent's behalf is a custom tool. With the Python SDK, its output goes back through the same method that sends user messages, `client.beta.sessions.events.send`, carrying an event of type `user.custom_tool_result`:

```python
client.beta.sessions.events.send(
    session_id=session.id,
    events=[
        {
            "type": "user.custom_tool_result",
            "custom_tool_use_id": "sevt_abc123",
            "content": [{"type": "text", "text": "All 42 tests passed."}],
        }
    ],
)
```

The `events` argument is a list, even for one result. Here `sevt_abc123` stands for the ID of the call being answered, and the text block holds what the test run reported.